**`has version requirements too complex to intersect` and `has an invalid version requirement`**

These two Claude Code plugin dependency errors point at the version ranges themselves. They mean that a range isn't valid semver (semantic versioning), or that the combined ranges can't be intersected. The first message appears in the form `... has version requirements too complex to intersect`. To clear either error, fix the invalid range or simplify long `||` chains.